**Q: So I listed a couple of skills in my subagent's `skills` field, spawned a Claude Code teammate from it, and the field seems to do nothing. Did I break something?**

Nothing is broken. Claude Code doesn't apply a subagent definition's `skills` field to an agent team teammate. Changing the display mode won't help, because the field is skipped both for in-process teammates (reached through the agent panel) and for split-pane teammates (each in its own pane). A teammate loads its skills from your project and user settings instead, so a skill that it needs has to be available from there. Agent teams, in which a lead session coordinates teammate sessions, are experimental and need `CLAUDE_CODE_EXPERIMENTAL_AGENT_TEAMS=1`.